**Getting to the Claude for M365 setup wizard**

Before an admin can launch the wizard that deploys the Claude Office add-ins through an LLM gateway, Amazon Bedrock, Vertex AI or Microsoft Foundry, the financial services marketplace has to be added in a shell. Its name differs between the two commands: it is added as `anthropics/financial-services` and referenced at install time as `claude-for-financial-services`.

```bash
claude plugin marketplace add anthropics/financial-services
claude plugin install claude-for-msft-365-install@claude-for-financial-services
```

With the plugin in place, typing `/claude-for-msft-365-install:setup` inside Claude starts the wizard.